**What Claude cannot see during computer use**

Text from your own session could loop back into the model if it showed up in a screen capture. The Claude Code CLI prevents this during computer use on macOS by omitting the terminal window from every screenshot. You can still look at the terminal yourself, and it stays visible even when Claude has full control of the screen, but it is never part of what Claude views. This protection, the exclusion of the terminal from screenshots, is built in and needs no setup. On Team and Enterprise plans, computer use is a public beta.